# The CLI default environment for Claude Code cloud sessions

Every Claude Code cloud session runs in a cloud environment, which defines its network access, environment variables and setup script. Cloud sessions are available on Pro, Max, Ultra and Team plans, and to Enterprise users whose seat includes Claude Code. When a session is created from the terminal, for example with `claude --cloud`, the `/remote-env` command determines which environment it uses by default.

```text
/remote-env
```

The command shows a picker of your existing environments. Its scope is narrow: it records a default and does nothing else. No session starts, and environments can't be added or edited from it. Those tasks belong to the environment selector.

The choice is written to the `remote.defaultEnvironmentId` key in your user settings. Because it lives at the user level, it follows you into every project on the machine until you change it. A higher-precedence settings layer wins, however, so a repository whose project settings define the same key overrides your pick there. IDs of self-hosted environments, which look like `ccpool_...`, are treated more strictly, and Claude Code honors them only from certain settings layers.

A saved pick can go stale. If the environment is archived, CLI cloud sessions start in the fallback environment until you run `/remote-env` again and choose another.

This personal CLI default is distinct from the organization's default environment. An Owner selects that one at claude.ai/admin-settings/claude-code. In the Desktop app, the mobile app and at claude.ai/code, it fills the selector when a member hasn't picked an environment.